`ant apply .` is the command that creates the shared agent and self-hosted environment of the webhook demo in anthropics/claude-quickstarts. It is run from the `managed-agents/self-hosted-sandboxes/webhook-demo/` directory:

```sh
ant apply .
```

The command shows the plan, creates both resources once you approve, and records their IDs in `claude-lock.json`. The setup requires the `ant` CLI at version 2.0 or later, along with `jq`.